A property developer's finance director has a floating-rate loan and is thinking of exchanging the variable payments for fixed ones. Before calling a bank, he wants an indication of the fixed rate for several lengths of deal and of how sensitive the deal's value would be to rates.

Interest rate swaps are priced on LSEG's LFA MCP Server by the `ir_swap` tool, which the LSEG Financial Analytics Plugin files under `~~swaps`. It works in two phases. First it lists templates by currency or index, so he can find the one matching his loan. Then it prices swaps at the tenors (lengths) he specifies. The tool returns par rates, DV01 and NPV. The par rate is his indicative fixed rate, DV01 measures the value change for a one-basis-point rate move, and NPV is net present value.